Kwame leads a platform team and has installed a colleague's Claude Code plugin from a marketplace. He isn't developing it and has no working copy, but he wants to see how it scores on its own test cases before recommending it.

`claude plugin eval` (Claude Code v2.1.269 or later) takes an installed plugin's name as the target, written as `name` or `name@marketplace`. For a skills-directory plugin the form is `name@skills-dir`.

```bash
claude plugin eval deploy-helper@team-market
```

Claude Code reads the plugin and the cases in its eval directory either in place or from the installed copy. The results go under `./evals/results/` in the directory where Kwame ran the command. If he passes `--eval-dir`, they go under `./<dir>/results/`, with `<dir>` being the directory he named.